**Q: What does Campfire say automation means for the accountant's role in the long run?**

A: John Glasgow, CEO and Founder of Campfire, stated the aim in Anthropic's case study: "Our ultimate goal is to elevate the accounting profession." Campfire builds Claude-powered accounting software for high-growth tech companies. By automating the routine and repetitive parts of accounting work, it aims to turn accountants from number-crunchers into strategic advisors who focus on driving business growth and making high-impact financial decisions. This is Campfire's own vision, in which automation will eliminate tedious manual work and free accounting professionals to become strategic partners to their businesses.